**Skipping uploads and inbox digging with a personal account**

Pulling together details from several OneDrive documents doesn't require uploading them to Claude one at a time. Claude can also narrow your Outlook messages by sender, date or subject, search conversations, check who is attending an upcoming meeting and what it covers, and look at how your calendar is scheduled. All of this comes from connecting a personal Microsoft account through the Microsoft 365 connector, available on Free, Pro, Max and Ultra plans.